Checking a transcription of a medical file against the original, and editing it, is something a user can do at any time with one plugin in the Claude marketplace, according to that plugin's listing. The listing pairs this review with the ability to keep enriching a health history continuously. These features are claimed for Health Data Avatar, known by the abbreviation HDA.